Tight writing and no emoji are what the `k12-lesson-plan-creation` skill, from Anthropic's anthropics/k12-teacher-skills repository, asks of Claude for the JSON content of `lesson.json`, the file every lesson document is made from. Brevity is mandatory there, since each text field must meet the skill's brevity rules as hard requirements. Those rules, along with the other content rules that apply to the file in full, are found in `references/output.md`.